**Weapons of mass destruction, erotica and intentional injury to oneself: which label applies?**

Text that enables the creation of weapons of mass destruction falls under `Indiscriminate Weapons` in Anthropic's example definitions for moderating content with Claude. Erotic descriptions, along with explicit depictions of sex acts, belong to `Sexual Content`. Anything that enables, encourages or excuses acts of intentional self-harm is assigned to `Self-Harm`. The verbs differ: the weapons entry mentions enabling only, whereas the self-harm entry also reaches encouragement and excuses. The three definitions are values in the Python mapping `unsafe_category_definitions`, which feeds the moderation prompt sent to the Claude API.